The `CLAUDE.md` of `anthropic-sdk-typescript` has several rules on preserving data in requests. API output that goes into a new request is carried across as raw data, because rebuilding it from typed properties drops whatever the current version doesn't model. A value meant to be omitted has its key left out instead of being sent as `null`, since the API can treat the two differently. An empty list is a real value, not an absent one. A helper (hand-written public code built on the generated client) copies a caller's list or map and never changes it.